A training coordinator at a full-service firm must run separate AI sessions for deal lawyers, trial lawyers, and the regulatory group, plus one for lawyers on secondment to client companies. He needs examples sorted by the kind of work each audience does.

The use cases in Anthropic's deployment guide for the legal industry are arranged in a way that fits his schedule. The guide organizes Claude use cases into four groups: in-house departments, transactional practice, litigation and disputes, and compliance and regulatory work. Deal lawyers map to transactional practice, trial lawyers to litigation and disputes, the regulatory group to compliance and regulatory, and the seconded lawyers to in-house departments. Anthropic described this arrangement when it introduced the guide in the article "Deploying Claude across the legal industry" on May 15, 2026.